The fingerprint of the new certificate authority (CA) still matters after you revert a Claude Enterprise MCP tunnel to its old CA. In the tunnel check, include it among the expected CAs whenever a proxy might still serve a certificate that the new CA issued. That condition covers proxies on added hosts as well. The Owner then compares the list, new CA included, with **Certificates** on the tunnel's page.